An operations manager at a shipping company has written a long checklist for the AI agent that sorts incoming requests. Each new kind of request sends him back to add another line, and he wonders whether listing actions is the right way to guide an agent at all.

Code with Claude has a session that takes up this question. Its page on claude.com, about teaching agents to learn from your team, lists among its topics writing skills that "teach agents how to think (not what to do)."

The distinction matches his problem. His checklist tells the agent what to do, one case at a time, while the session covers skills written to convey a way of thinking. To hear the topic in full, he can use the "Watch recording" option on the session page.